After a laptop died, a developer at a boat-charter business hoped to recover a vendor's password by fetching the login she had registered for Claude months earlier. The reply showed the name and hosts, but no password.

That is how the Claude Tag API (beta, Claude Enterprise organizations only) treats a Bundle's credentials. A credential in a response holds the same fields as the request that added it, except that its `auth` object leaves out every field marked secret. For a `basic` credential, both `username` and `password` are secret, so neither comes back. For a `bearer` credential, each header's `value` is omitted. For a `gcp_service_account_key` credential, `key` is omitted, while `scope` is not a secret field.

She has to get the password from somewhere other than this API, and any tool she builds should expect those fields to be missing.